A support lead at an online shop read an incident update that listed error codes and service names, and she still could not tell her agents what customers were going through.

The investigation checklists for `incident-investigate`, a skill in Anthropic's claude-tag-oncall plugin, make breadth of user impact the first severity question. They separate five cases: everyone, a region or cohort, one customer, internal only, and nobody yet. Claude is told to describe the impact first as what people experience, with "can't check out" as the example, and only then to give the share affected. An update written that way opens with the thing her agents would hear from callers, followed by how many shoppers it touches. This guidance applies when the team's oncall memory, its saved oncall notes, is silent on severity or Claude must argue for a level.